Felipe has just set up a new laptop and wants to watch his Claude Code work from a tablet. One command quits with an error. A similar-looking one opens a normal session, yet nothing is reachable from the tablet.

Both symptoms fit a missing login. Claude Code Remote Control, which connects claude.ai/code or the Claude mobile app to a local session, requires signing in through claude.ai. Without an eligible login, the two commands behave differently:

- `claude remote-control` exits with an error.
- `claude --remote-control` starts an interactive session with Remote Control off.

To fix it, Felipe runs `claude`, uses `/login` to sign in through claude.ai, and then runs his Remote Control command again. The account has to be on a Pro, Max, Ultra, Team or Enterprise plan, because API keys are not supported.